The owner of a two-person online store, Priya, has found a fraud prevention add-on for Claude and wants to know what she needs before it will do anything. She has never been a customer of the company behind it.

The add-on is the Fingerprint connector for Claude, which links Claude to Fingerprint's device intelligence platform. Getting started means connecting it to a Fingerprint account, and Claude then queries the user's Fingerprint workspace to answer questions. Someone who already has an account simply connects it. Priya is new to Fingerprint, so her first step is to sign up, which the listing says is free at fingerprint.com. After that she connects the new account. The connector's page in the Claude marketplace carries an "Add to Claude" link.